A freelance developer has just started a chatbot server on her development machine, listening on port 4000, and wants to send it one request by hand before involving Zoom at all. The Team Chat webhook guide in the Zoom plugin for Claude (in the anthropics/knowledge-work-plugins repository) shows how to do this with curl. A webhook is an HTTP POST request that Zoom sends to a bot's endpoint when an event occurs, so the manual test is also a POST with a JSON body:

```bash
WEBHOOK_BASE_URL="http://YOUR_DEV_HOST:4000"

curl -X POST "$WEBHOOK_BASE_URL/webhook" \
  -H "Content-Type: application/json" \
  -d '{"event":"test"}'
```

She replaces `YOUR_DEV_HOST` with her own development host and runs the command. The guide warns that this request will fail signature verification, and it gives "Invalid webhook signature" as the expected response.